**Q: I'm filling in a dependency inventory for our C# services and one row is Anthropic.Mcp. When did it reach 1.0, and where does it come from?**

Version 1.0.0 of Anthropic.Mcp was released on 2026-10-21. The package is part of the Anthropic C# SDK, whose code lives in the repository anthropics/anthropic-sdk-csharp.

For your inventory, keep the two package names apart, because they carry different version numbers. Anthropic.Mcp was at 1.0.0 in that release, while the `Anthropic` package that it depends on had to be at 13.0.0 or later. The date also appears in a second role: the 1.0.0 release added support for a new API version that is itself named 2026-10-21.